**Q: Our switch on `evaluated_permission` has no deny case. Is that a bug?**

I inherited a Claude Managed Agents client written in TypeScript. For `agent.custom_tool_use` events, it handles `"allow"` and `"ask"` and lets anything denied fall through. Won't a denied call sit unanswered?

**A:** It won't, and the missing case is intentional. `evaluated_permission` is the permission outcome attached to each custom tool call. When it comes back as deny, the server answers the call itself. Your client has nothing to do: it doesn't run the tool, and it doesn't send a `user.custom_tool_result`. A comment after the switch is enough to tell the next reader.

One warning applies if you move to the SDK's session tool runner, `client.beta.sessions.events.toolRunner`. Use the latest SDK, because an older runner can run a denied call.